**HIPAA configuration restrictions persist until Claude Desktop restarts**

The HIPAA configuration, an organization setting on Claude Enterprise plans, restricts features in products such as Cowork (local mode). After Claude Desktop has run under the configuration, it keeps some of those restrictions until it restarts, whichever organization the member switches to. Switching organizations is therefore not enough to lift them. Restarting Claude Desktop is the fix when a member reports that restrictions remain after a switch.